Claude may begin answering in a Slack workspace's channels while a Slack guest is in them if the workspace loses a stored guest policy of `restrict`. With the Anthropic Terraform provider, that loss can follow from an omission, because a stored value missing from `settings` is cleared on apply. Adding the stored value to `settings` keeps it in place. The setting concerned is `guest_policy`, on the `anthropic_beta_claude_tag_slack_workspace` resource.